A solutions architect at a consultancy has to brief a client on every way an application can follow what happens in Zoom meetings, and he wants a complete list before the call.

The guide "Retrieve Meeting Details and Subscribe to Events", part of the partner-built Zoom plugin for Claude in anthropics/knowledge-work-plugins, identifies five patterns and names the plugin skills that each one needs:

1. Server-side webhooks (HTTP): `zoom-rest-api` → `webhooks`
2. Server-side WebSockets: `zoom-rest-api` → `zoom-websockets`
3. Client-side SDK events: `zoom-rest-api` → `zoom-meeting-sdk`
4. Real-time media events: `zoom-rest-api` → `rtms`
5. Polling the Reports API: `zoom-rest-api` only

All five use the `zoom-rest-api` skill. The first four chain it into a second skill, shown by the arrow, and the Reports API pattern is the one exception. The architect can present the choice as a question of which second skill, if any, fits the client's case.